Some agents built on the Claude Messages API follow tool results with a system message that passes along a handoff note or states a decision. If yours works that way, it needs one change on the way to Claude Opus 5.6: include an introductory line. No starting model is exempt, so the step belongs in Opus and Sonnet migrations alike.